**Turning off sandbox code execution in Chat**

An administrator of Claude Desktop on third-party (3P) may find Claude running code against Chat attachments even though `chatAdvancedFileAnalysisEnabled` is `false`. The cause is Unified Claude, which enables advanced file analysis on devices able to run Claude's virtual machine. Because that analysis shares its shell tool with the sandbox for tasks, removing the tool shuts it off, and shell commands in tasks and Code sessions go away with it. The way to remove it is a `"Bash"` entry in `disabledBuiltinTools`.